On deposits, the gotchas file of the proposal-builder skill in Anthropic's Small Business plugin tells Claude to pull terms from the owner's past proposals and flag any softening from the owner's standard. Its sample message:

```
Your usual deposit is 50%. I put 40% here since it's a repeat-adjacent
customer. Change it if you'd rather not.
```

The file reasons that deposit terms are cash flow, and that a quiet drop from 50% to 25% on a material-heavy job can leave the owner financing the customer's equipment.